**Walkthrough: returning a generated chart to a web app's user**

A reporting app sends a Messages request in which Claude uses the code execution tool to plot sales figures. The app then needs the resulting image on its own disk, and the Claude Files API provides it.

**Step 1: find the ID.** Look in the Messages response that produced the chart. Its `bash_code_execution_tool_result` content block holds the `file_id` of the generated file.

**Step 2: fetch the bytes.** With the Python SDK:

```python
import anthropic

client = anthropic.Anthropic()

file_content = client.files.download(file_id)
file_content.write_to_file("sales_chart.png")
```

Over HTTP, the equivalent request is `GET /v1/files/{file_id}/content`.

**Step 3: pick the right file.** The call succeeds for the chart because its metadata shows `"downloadable": true`, which holds for files that skills or the code execution tool create. The dataset that the app uploaded as input is different. Uploaded files cannot be downloaded, and asking for one gets a 400 error.

**Step 4: keep the ID on the server.** It is tempting to let the browser send a `file_id` back when the user clicks a download button. A file, however, belongs to the workspace it was uploaded in, not to an end user or conversation, and any request in that workspace can reference it. An app must never accept file IDs from untrusted sources, so this one records on the server which ID belongs to which user and looks it up there.

The saved image may also hold provenance data. On the Claude API, supported image, video and audio files that Claude produces with the code execution tool carry signed C2PA Content Credentials when they are downloaded, and this includes files created by skills.